**Two admin routes to attaching a bundle by channel name**

An Owner who wants a Claude Tag bundle on all Slack channels matching a name pattern starts under **Claude's access** at `claude.ai/admin-settings/claude-tag`. One route is the **Advanced** tab of a workspace's page or the **Slack** page, where **Auto-join channels** appears under **Channels** with one pattern per row. There, **Add pattern** creates an unlisted pattern and **Add bundle** attaches the bundle to its row. Another route uses a dialog with **Applies to** (one workspace or all), **Channel name pattern**, and **Bundle** fields, opened from the **Channels** tab through **Add**, then **Add a channel rule…**.